An automation developer, Samir, forwards Claude Code's approval requests to a team chat bot through a hook. In a disposable VM he set the variable that should let deletes of critical paths, such as the working directory, run freely, but they still got their usual prompt or denial.

`CLAUDE_CODE_EVEN_MORE_DANGEROUSLY_SKIP_PERMISSIONS` (Claude Code v2.1.311 or later, `bypassPermissions` mode) does nothing when something else handles permission prompts. These cases count:

- a `--permission-prompt-tool` or an Agent SDK `canUseTool` callback, when `--permission-prompts none` isn't used
- a `PermissionRequest` hook, whatever its matcher
- a mod that handles that event

Samir's hook is a `PermissionRequest` hook, so narrowing its matcher would not help. He has to remove the hook, or whichever mod, tool or callback applies, and restart `claude`. Afterward `rm -rf ~` can run unasked, so this suits only an isolated environment he can afford to lose.